Adding one to a counter that several local Claude Code sessions share takes three steps in a mod: fetch the stored number now, save it plus one, and refresh the drawing. `$.store` handles the first two, and writing the reactive `$.state` value triggers the redraw. All three go in the button's `onPress`:

```javascript
import { atom, update } from 'claude-code'

const count = atom({ plugin: 'hello-tabs', key: 'count' }, 0)

// In the button
onPress: async () => {
  const saved = Number((await $.store.get('count')) ?? 0)
  await $.store.set('count', saved + 1)
  await update($, count, () => saved + 1)
}
```

The read and save are not atomic, so a race with another session remains possible.